`RUNBOOK.md` and `references/environment-variables.md` are two supporting files of the probe-sdk skill, the Zoom Probe SDK reference in the partner-built Zoom plugin for Claude. The runbook, listed under Operations, is a 5-minute preflight and debugging checklist. The environment variables file covers the optional `.env` keys and explains how to source their values.